**`project_file`: contents and ID forms**

`project_file` identifies a file upload among a claude.ai project's attachments in the Claude Enterprise Compliance API. PDFs, images, and spreadsheets are examples. The ID takes one of two prefixes: `claude_file_`, or `claude_proj_file_` when the project is in the new projects experience (one ongoing conversation in which Claude starts a thread per task). Whichever prefix appears, the content is retrieved with Download file content.